The owner of a small print shop likes to start cold emails by telling prospects how much she admires their company, and she wonders whether that warmth helps. According to the Slop Test, a reference file of the outreach-composer skill in Anthropic's small-business plugin, it hurts. The third of its four fast checks asks whether a draft opens with a compliment about the prospect's business, and the instruction to Claude is short: "Delete it."

The file calls "I've been following your work and I'm impressed by what you're building" the single most recognizable opener in cold email. Because everyone uses it, the file says, it signals a mass send. In place of praise, a draft should open with the specific reason the print shop is writing.